A freelance consultant, Priya, is planning an equipment checkout tool for a client that works in Workiom. Her sketch has three screens and a logo, and she wonders whether a generated tool is limited to a single page and where it would live once built.

The `workiom-vibe-apps` component of the Workiom plugin in the Claude marketplace covers this case. According to the plugin's listing, it generates Workiom "vibe apps": self-contained static web apps of one page or several, plus any assets they need. Three screens and a logo fit that description.

As for location, the listing says a vibe app runs inside a Workiom tenant, at an address of this form:

```
{tenant}.workiom.com/vibe/{appId}/
```

The parts in braces are placeholders for the tenant and the app's ID, so Priya's tool would run under her client's tenant on `workiom.com`.